**Q: I've been an engineer for years and I'm evaluating Claude on Azure. How big a coding job does Anthropic say it can take on?**

On its Claude in Microsoft Foundry page, Anthropic says that Claude "can complete complex engineering tasks to solve problems that would typically take a full day of engineering work." The yardstick is therefore a typical full day of engineering effort. The same passage says that Anthropic's models are at the forefront of coding, math and reasoning skills. Both statements are Anthropic's own claims about Claude in general. Coding is the first of four use cases on that page, followed by customer support, productivity and financial analysis.